**Worked example: planning lessons for a PDF question-answering project**

A developer plans an assistant that answers questions about product manuals in PDF form, and she maps the work to Claude Academy's course "Claude with Amazon Bedrock".

She starts with Working with the API, since she has not yet sent Claude a request. Accessing the API and making a request come first. Multi-turn conversations, system prompts and streaming relate to her chat interface, and the module also covers temperature, controlling model output and structured data.

Finding the right passage in the manuals sends her to Retrieval Augmented Generation (RAG). She notes text chunking strategies and text embeddings, then the lessons on the full RAG flow and its implementation. BM25 lexical search, the multi-search RAG pipeline, reranking results and contextual retrieval complete that module.

From Features of Claude she marks PDF support and citations as most relevant, along with the two caching lessons, prompt caching and rules of prompt caching. Extended thinking and image support are there too, and a 3-minute quiz, the sixth of eight, ends the module.

To check answer quality she adds Prompt evaluations, with its typical eval workflow, test dataset generation, running the eval, and model-based and code-based grading. Prompt engineering supplies the lessons for revising her prompt: being clear and direct, being specific, XML tag structure and providing examples.